**What's the tiebreak order when Claude API configurations come out level on speed in an eval-based latency search?**

Quality, then cost, then distance from the baseline. Under rule 5 of a measured latency search, configurations count as tied when rule 4's test, the one chosen to detect a difference in seconds, cannot separate them. Slightly different raw timings can therefore still be a tie. Among tied configurations, the one with higher quality wins. If that doesn't settle it, lower cost wins. Should they still be level, pick the one with fewer changes from the baseline. A cheaper option thus loses to a tied option with better quality.